After weeks in staging, Chidi knows what his support agent needs to reach. He now wants its access frozen for production and looks for a walkthrough to follow.

He is using the `openshell-policy` quickstart in Anthropic's claude-quickstarts repository, which holds Claude Managed Agents sessions in NVIDIA OpenShell sandboxes to a signed ceiling on network access. It has two phases, Discover for staging and Run for production. The README says no demo walks through the Run phase yet.

The parts are ones he already knows, though. Run uses the same dispatcher, prover and audit collector as the demo, with one setting:

```yaml
proposals: false
```

With proposals off, a blocked agent stays blocked and says so, and the reviewer only answers "no". The starting policy is frozen and changes by a reviewed commit that is proved in CI.